An office manager at a small architecture firm is fielding a question from the partners. Some staff use the firm's Team plan, two interns have Free accounts, and one partner pays for Max personally. They all want to talk their prompts into their phones, and the manager wonders who would need an upgrade. One designer would also like to speak French.

Nobody needs to change plans. Dictation, which lets people speak prompts in Claude for iOS or Android instead of typing them, is open to every Claude user: Free, Pro, Max, Ultra, Team, and Enterprise. The one qualification concerns the designer. French is a supported dictation language, but support for every language other than English is in beta. To begin, each person starts a new chat in the mobile app and taps the microphone icon at the right of the input field.